**I've just picked up maintenance of the validate-plugins action in anthropics/claude-plugins-community and have never shipped a version of it. What does a release involve, start to finish?**

The RELEASING.md file for the validate-plugins GitHub Action, which runs CI validation for Claude plugin marketplace repositories, lists five steps:

1. Merge the changes to `main`.
2. Note the merge commit SHA with `git rev-parse HEAD`.
3. Tag that SHA and push the tag: `git tag -a validate-plugins/vX.Y.Z -m "..." <SHA> && git push origin --tags`.
4. Update the "current SHA" line in the README usage block.
5. Open PRs against the consuming repos that bump their pinned SHA.

The last step follows from the pinning rule: consumers must reference a full commit SHA, so their workflows stay on the old commit until the pin is changed.